**Q: Claude's sandbox code loops over my tool a few hundred times. How long can one chunk of Python run before something cuts it off, and how would I notice?**

In programmatic tool calling, where code in the Claude API's code execution tool calls your request's other tools, each Python cell has a 90-second wall-clock limit.

A cell that goes over comes back as a normal code execution result, so inspect its contents. Two signs mark it: `return_code` is non-zero, and the output contains a `detection_timeout` status message.

Don't confuse this with the `execution_time_exceeded` error code, which the API returns when a whole tool call passes the maximum execution time. Programmatic tool calling requires `code_execution_20260120` or later and isn't available on Claude Haiku 4.5.